Customers of a sports-statistics provider run their Claude agents on a mix of old and new models. The provider's integration lead asks whether letting those agents sign in to the stats MCP server with their own identity works only on the newest ones.

It covers a wide range. Workload authorization grants, the JWTs that Anthropic sends an OAuth server on behalf of an agent in Claude Managed Agents (Claude API, beta, available by request), are supported with models including:

- `claude-fable-5-2`, `claude-mythos-5-2` and `claude-mythos-preview`
- `claude-opus-5-6` and `claude-sonnet-5-6`
- `claude-haiku-5-5` and `claude-haiku-4-5-20251001`
- Claude 4 models such as `claude-opus-4-8`, `claude-sonnet-4-6` and `claude-opus-4-5-20251101`

A customer still on `claude-sonnet-4-6` and another on `claude-opus-5-6` both fall within the supported list.